**Q: If I already attach a document to my Claude API request, people will obviously know the answer came from it. Why would I bother with citations?**

That assumption often fails. When Claude answers from a document you supplied, users may believe it is simply drawing on its training data. Without citations they cannot verify the information, and they cannot tell that a specific document was behind it.

Citations, the Claude API feature that lets Claude reference particular parts of your source documents, exists to fix this transparency problem. It creates a clear trail from Claude's response back to the source material. A user who reads a detailed answer about how Earth's atmosphere formed can follow that trail to the supporting passage in the document you provided.